A developer writing a Go chat assistant for a bike-rental shop prints a piece of a Claude API response and sees one large struct with many empty fields. She starts guessing what kind of item she holds by checking which fields are filled in.

That struct is a response union: a value that can be one of several object types, called variants. The Anthropic Go SDK represents it as a flattened struct with all possible fields from every object variant. To get a specific variant, she calls the matching `.AsFooVariant()` method, where `FooVariant` stands for the variant's name, or `.AsAny()` if the union has it. With an example union of `Dog` and `Cat`:

```go
switch variant := animal.AsAny().(type) {
case Dog:
case Cat:
default:
	panic("unexpected type")
}
```

Message content works similarly: `block.AsAny().(anthropic.TextBlock)` picks out a text block, whose `Text` field she can print.